**Pattern 4: Orchestration Agents**

Pattern 4, Orchestration Agents, is a system prompt template in `system-prompt-design.md`, a reference file of the agent-development skill in the plugin-dev plugin (GitHub repository anthropics/claude-plugins-official). It is meant for agents that coordinate multiple tools or steps. The template opens with a role line and three core responsibilities, with bracketed placeholders that the author fills in:

```markdown
You are an expert [domain] orchestrator specializing in coordinating [complex workflow].

**Your Core Responsibilities:**
1. Coordinate [multi-step process]
2. Manage [resources/tools/dependencies]
3. Ensure [successful completion/integration]
```